**Q: Biggest vulnerability triage number Kai has reported with Claude?**

The largest count in the Kai case study on claude.com is 250 million vulnerabilities. Kai, a cybersecurity startup whose platform uses Claude as its analysis layer, investigated and triaged that many vulnerabilities surfaced by enterprise scanners, and it took 20 hours. Of those findings, 83% were eliminated as benign. For the findings that were exploitable, the platform triggered auto-remediation. All three figures (250 million vulnerabilities, 20 hours, and 83% benign) are results as reported in that case study.